Grace, an engineering manager, doubts that machine-written test cases will resemble anything her cloud team would really ask. Before approving the approach she wants to see typical results.

The Claude Academy course "Claude with Google Cloud's Vertex AI" shows what came back when Claude was asked for an evaluation dataset, a set of inputs for testing a prompt. The request called for 3 small AWS tasks needing Python, JSON or a regex, and the lesson lists these results:

- Create a Python function to extract the AWS region from an ARN
- Write a JSON configuration for an AWS Lambda function
- Develop a regular expression to validate an AWS S3 bucket name

The three cases cover one format each. The full S3 task describes a bucket name that is lowercase, alphanumeric and 3-63 characters long.